**Which fields a parser can count on**

Mei is writing a small internal dashboard that shows her Claude Code work by repository. Her first version crashed on a missing key, so she needs to know what is always present in the output of `claude agents --json`, the scriptable side of agent view (in research preview).

Three fields are in every entry: `cwd`, the working directory; `kind`, either `interactive` or `background`; and `startedAt`, the start time in Unix milliseconds.

Background sessions carry two more. `id` is the short ID that `claude attach`, `claude logs` and `claude stop` accept. `state` is one of `working`, `blocked`, `done`, `failed` or `stopped`.

Mei therefore checks `kind` before she reads `id` or `state`:

```bash
claude agents --json | jq '.[] | select(.kind == "background") | {id, state, cwd}'
```